**Q: GoVola plugin for Claude: how many tools, and what are they called?**

One. The GoVola page in the Claude marketplace on claude.com has a Tools heading with a single entry under it, `search_flights`, written in lowercase with an underscore between the two words. No other tool is named there. That name matches what GoVola says the plugin is for: its listing describes finding flight offers, comparing routes and prices across airlines, and discovering alternatives such as multi-airline combos. If you are noting down what the GoVola plugin lists, `search_flights` is the only tool name to record.